**`OpenTelemetry` > `Traces` > `ContentMode`: the nesting in the Anthropic C# SDK**

`OpenTelemetry`, `Traces` and `ContentMode` form the path, outermost first, to the setting that controls content recording in traces from the Anthropic C# SDK. The two outer levels are each created with `new()` inside the initializer of `AnthropicClient`. The innermost takes an `OpenTelemetryContentMode` value, and `Content` records content. That type resolves through `using Anthropic.Core;`.

```csharp
using Anthropic;
using Anthropic.Core;

AnthropicClient client = new()
{
    OpenTelemetry = new() { Traces = new() { ContentMode = OpenTelemetryContentMode.Content } },
};
```